Aisha analyzes sales figures and wants a container with pandas and numpy installed that can call her company's data service without open access to the internet.

A single beta Claude API request to Create Environment covers it. The `cloud` type selects an Anthropic Cloud environment, `limited` networking restricts access, `allowed_hosts` names her domain, and `packages.pip` lists the Python libraries. Because packages are specified under `limited` networking, `allow_package_managers` must be `true`.

```bash
curl https://api.anthropic.com/v1/environments \
    -H 'Content-Type: application/json' \
    -H 'anthropic-version: 2026-10-21' \
    -H 'anthropic-beta: managed-agents-2026-04-01' \
    -H "Authorization: Bearer $ANTHROPIC_API_KEY" \
    -d '{
          "name": "python-data-analysis",
          "config": {
            "type": "cloud",
            "networking": {
              "type": "limited",
              "allow_package_managers": true,
              "allowed_hosts": ["api.example.com"]
            },
            "packages": {"pip": ["pandas", "numpy"]}
          }
        }'
```

She replaces `api.example.com` with her service's domain. In the response, `allow_mcp_servers` shows its default of `false`.